To stop runaway costs, a real-estate listing writer gives each brokerage its own workspace with a spend limit. After moving brokerages to paying from their own Claude accounts, the developer assumes those workspace limits still act as a brake.

Under Linked billing, a beta part of Claude Platform OAuth, they don't. Spend limits that the app owner configured for its organization and workspaces are not applied to requests billed to a customer. Two customer-side controls apply: the spend cap the brokerage sets for the app, and the monthly spend limit of the brokerage's organization. A brokerage that wants a ceiling can set a monthly cap for the app when someone with the Admin or Billing role approves it on Claude's approval page. When either control is reached, the Claude API refuses the request and doesn't charge the app owner.